**I'm new to administering Claude Code. There's one GitHub repo of plugins we don't want staff using as a marketplace. How do I ban it, and what about people who already added it?**

Use `blockedMarketplaces`, a managed-only setting that blocks plugin marketplace sources for your organization:

```json
{
  "blockedMarketplaces": [
    { "source": "github", "repo": "untrusted/plugins" }
  ]
}
```

The value is an array of marketplace source objects, in the same forms that the allowlist setting `strictKnownMarketplaces` accepts. Claude Code checks the blocklist when someone adds a marketplace and also on plugin install, update, refresh and auto-update, so the check reaches marketplaces that were added earlier. The key is unset by default, which means that no marketplace is blocked.